**HIPAA and memory stores in self-hosted sandboxes**

HIPAA eligibility does not extend to memory stores in self-hosted sandboxes, nor to any other sub-feature of Claude Managed Agents (beta). The HIPAA status and the zero data retention (ZDR) status of Managed Agents apply to these Claude API endpoints:

- `/v1/agents`
- `/v1/sessions`
- `/v1/environments`

ZDR has an exception for self-hosted Managed Agents under Legacy ZDR. The HIPAA status is "not eligible" across all sub-features.